**Q: I've done privacy work for years and I'm wary of tools that reason from general law. Am I right that the privacy-legal triage skill goes by our company's own commitments?**

You are. The use-case-triage skill in the privacy-legal plugin (Anthropic's anthropics/claude-for-legal repository) tells Claude to always read this configuration file before triaging:

```
~/.claude/plugins/config/claude-for-legal/privacy-legal/CLAUDE.md
```

The privacy impact assessment (PIA) trigger criteria, regulatory footprint and privacy policy commitments recorded there are to be treated as authoritative. The skill gives its reason in these words: "Generic privacy law reasoning is not a substitute for what this company has actually committed to."